**My Managed Agents session asked me to approve a tool call, but that tool is set to `auto`. I thought only `always_ask` tools need approval?**

Both policies can lead to an approval request. In Claude Managed Agents, each tool call is evaluated against the tool's permission policy, and the outcome `ask` means your client has to decide. A call evaluates to `ask` in two cases:

- The tool has `permission_policy: { type: 'always_ask' }`.
- The tool has `{ type: 'auto' }` and the server reached no determination about the call.

The second case is what you hit. Either way, the tool-use event on the stream carries `evaluated_permission === 'ask'`, and you answer it with a `user.tool_confirmation` event. A client whose tools all use `auto` therefore still needs confirmation handling.